No login is needed to look through publicly shared Claude artifacts (things people have made by describing them to Claude), and no coding is needed to adapt one. What adapting does take is a Claude account: the person selects "Make your own" and says in words what should change. Outside the EU and UK, where it isn't offered, the place to do this is Claude's public Explore page, found at claude.ai/explore.